**Where moderate issues and valuable feature requests rank in an MCP SDK**

A feature request that maintainers consider valuable shares a priority level with issues of moderate importance in Model Context Protocol (MCP) SDK repositories. Both fall in the middle of the required scale, beneath critical problems (`P0`) and significant bugs that hit many users (`P1`), yet ahead of nice-to-haves (`P3`). When such an issue is actionable, which is the condition for any priority label, it is tagged `P2`.